**Q: It looks to me like service accounts have their own membership path on a Claude API workspace, apart from `/members`. Have I got that right?**

Yes. From the workspace side, service accounts are handled as workspace members under a `service_accounts` subpath:

```
GET  /v1/organizations/workspaces/{workspace_id}/service_accounts
POST /v1/organizations/workspaces/{workspace_id}/service_accounts
```

The `GET` request is List Service Account Workspace Members. The `POST` request is Create Service Account Workspace Member.

Check your credentials before calling either one. Both require an OAuth access token with the `org:admin` scope, which comes from `ant auth login --scope org:admin` or from a workload identity federation rule. Admin API keys are not accepted.